**New-chat review of an AI answer**

Starting a new chat is a way to check an answer from Claude or another AI for hallucinations, the errors in which the AI makes something up. The user opens a new chat and asks the AI to do two things with the answer: find errors in it, and confirm that the sources support the statements. Anthropic suggests this for any answer the user is unsure about.